Because a meeting prep file carries client data, it should hold what the upcoming meeting needs and nothing more, and all of that data is handled as confidential. While reading the data, Claude is also told to look out for milestone triggers. These directions appear in `/pre-meeting`, the skill for building client review prep documents in Claude for Financial Advisors, Anthropic's plugin of workflows for Claude Cowork.